**Why the first content block may be a tool list**

Code that reads `content[0]` of a Claude Messages API response can get a list of tools when the request uses the Model Context Protocol (MCP) connector with beta header `mcp-client-2026-11-21` or `mcp-client-2026-09-15`. Such responses may start with one `mcp_tool_listing` block per server that the API asked for tools. This Python SDK line shows what a response named `second` contains:

```python
print([block.type for block in second.content])
```

Select blocks by that `type` value instead of by position.